**Dynamic workflows became the default in release 0.20.0**

Dynamic workflows were turned on by default in version 0.20.0 of self-hosted Claude Managed Agents. From that release, an agent whose `multiagent` type is `multiagent_20261001` could begin a workflow run unprompted, and one run could start up to 1,000 agents. The first run also narrows your rollback options to restoring a backup, which discards anything written afterward. Hold `workflows.enabled` at `false` until you have settled on 0.20.0. If workflows stay on, limit what a run spends.